# Decision guide: when a DMCA takedown should not go ahead as planned

Send mode in the ip-legal plugin's takedown skill (Anthropic's claude-for-legal repository) drafts notices under DMCA §512(c)(3), and it gives Claude several conditions under which to flag, stop or pause.

**Is the service provider, the content or the infringer outside US jurisdiction?** If so, the skill calls for a flag. Section 512 is US federal law that runs against providers subject to US jurisdiction, so the US notice may be the wrong instrument, or a local regime's notice may have to accompany it.

**Does the sender hold only a non-exclusive license?** The skill notes that such licensees typically cannot send takedowns on the licensor's work. It looks for outright ownership or an exclusive license that carries takedown authority.

**How did the user rate fair use?** The rating is recorded in the notice file in every case. A rating of "unlikely" lets the process continue. A rating of "debatable" or "likely" ends the drafting, and the matter is routed with this message: "Fair use is debatable/likely on these facts. Sending a takedown on a use that is protected by fair use is the exact §512(f) exposure the statute creates. Route this to counsel before any notice goes out."

**Can the sender say yes to all four good-faith questions?**

- Has the sender confirmed ownership, or takedown authority through an exclusive license?
- Has the sender confirmed that the use is unlicensed, with no prior deal, implied license or Creative Commons grant that would cover it?
- Has the sender considered fair use?
- Has the sender looked at the accused content itself, and not merely at a report about it?

With yes on every question, the skill treats the good-faith belief as colorable. Any no leads to a pause.